# What user removal does in Claude Enterprise

User removal in a Claude Enterprise organization ends access immediately. It doesn't delete the person's account or their data. Admins winding down Claude Enterprise after a move to Claude Desktop on 3P (the desktop app on a third-party inference provider) should treat deletion as a separate matter: for deleting a removed user's data, the contact is Anthropic Support.